A developer wondering what their organization receives about Claude Code sessions should know that the organization chooses the contents. When it has set an OpenTelemetry collector in the Enterprise Admin Console, the baseline is the computer user name plus usage figures like token counts. Prompts, Claude's responses, and tool inputs and outputs go along when content capture is chosen. The computer's name and ID are sent where computer names are collected, and End-user attribution brings in the sign-in name or email. Both the destination and the contents appear in the Telemetry row of `/status`.